**Q: I want the agent to tidy up after itself by archiving old memory stores and redacting outdated memory versions via the API. Can that run in a `limited` sandbox?**

That cleanup has to run somewhere else. From a `limited` cloud sandbox in Claude Managed Agents (beta), Claude API calls that archive a memory store or redact a memory version fail with 403. So do calls that create, update or delete memory stores or memories.

The result is the same with a key from the session's organization and with a key from another organization. This restriction is already in force, ahead of the staged rollout of other errors from December 14, 2026. It covers API calls only: files in memory stores mounted under `/mnt/memory/` stay readable and writable as each store's access mode allows.